A ticket reaches Grace on the IT help desk: a user's import keeps failing with **Couldn’t unpack this export** and the code `UNPACK_FOLDER_BLOCKED`, even after a retry.

Claude Desktop on third-party (3P) can't use `import-bundles`, the folder in the user's application-data directory where it unzips export files. Grace fixes it on the user's device:

1. She has the user quit Claude Desktop, because closing the window can leave the app running.
2. She deletes `import-bundles`, whether it's a folder, a file, or a link. For a link, she deletes only the link and leaves its target.
3. The user opens the app and imports the same file, and the app creates the folder again.

The folder holds only unzipped copies; the export files stay where the user saved them. If the message returns, Grace sends the code and a diagnostic report to her Anthropic representative.